**Questions and Answers: The Claude Android App**

**When did Claude come to Android?**
Anthropic announced the Claude Android app on July 16, 2024.

**Which platforms did Claude cover once the app launched?**
Three of them. The Android release meant Claude was available across the web, iOS and Android.

**Where does a user get the app?**
On Google Play. Anthropic's instruction for getting started with the Claude Android app was to download it there.

**Was the app presented as a work tool or a personal one?**
Both. Under the heading "Talk to Claude from anywhere," Anthropic invited people to use Claude for work or for fun.

**What example uses did Anthropic give under that heading?**
It named four, each tied to a moment in a user's day:

1. Drafting a business proposal between meetings
2. Translating menus while traveling
3. Brainstorming gift ideas while shopping
4. Composing a speech while waiting for a flight

**What do those examples have in common?**
Every one pairs a task with a situation in which the user is out and about or in between other things: a break between meetings, a trip, a shopping outing or a wait for a flight. The tasks themselves range from writing (a proposal and a speech) to translation (menus) and idea generation (gifts).